Tomás wants to know how much text his agents read during a supplier-research job. His first attempt counted only `usage.input_tokens` and left out cached tokens. His second crashed on a thread where one field was None.

In Managed Agents (beta), a thread's input is spread over four counters: `usage.input_tokens`, `usage.cache_read_input_tokens`, and two cache-write counters under `usage.cache_creation`, one for 5-minute writes and one for 1-hour writes. The `cache_creation` object is None when a thread had no cache activity, so the code must test it before touching those fields. In Python:

```python
def total_input(u):
    cache = u.cache_creation  # None on threads with no cache activity
    return (
        u.input_tokens
        + u.cache_read_input_tokens
        + (cache.ephemeral_5m_input_tokens if cache else 0)
        + (cache.ephemeral_1h_input_tokens if cache else 0)
    )
```

He calls it with `thread.usage` for each thread of the session.